**ListToolsRequest and ListToolsResult**

`ListToolsRequest` is the Model Context Protocol (MCP) message that an MCP client sends to ask an MCP server which tools it provides. The server's reply is a `ListToolsResult`, which contains the complete list of available tools. For instance, the MCP client in your application's server sends a `ListToolsRequest` to a GitHub MCP server and gets that server's tools back in a `ListToolsResult`.